**Design note: relying on interleaved thinking in Managed Agents**

*Goal.* Our agent's next step depends on what each tool returns, so we want interleaved thinking, where Claude can reason about one result before making another call.

*Behavior by product.* In Managed Agents the feature is always on. It comes with adaptive thinking, which Managed Agents sets. In the Messages API it is also a part of adaptive thinking and is on by default.

*Platforms.* Managed Agents support is listed for the Claude API, Claude Platform on AWS and Claude Models on Google Cloud (Anthropic managed). Amazon Bedrock and Amazon Bedrock (bedrock-runtime) offer interleaving through the Messages API only, which removes them from this design.

*Candidate 1: the Claude API.* Managed Agents and the Messages API share one set of available models:

- Claude Fable 5.2, 5.1, 5
- Claude Mythos 5.2, 5.1, 5, and Claude Mythos Preview
- Claude Opus 5.6, 5.5, 5, 4.8, 4.7, 4.6
- Claude Sonnet 5.6, 5.5, 5, 4.6
- Claude Haiku 5.5

*Candidate 2: Claude Models on Google Cloud (Anthropic managed).* Both APIs are covered here too, with the same models except one. Claude Mythos Preview is missing, leaving Claude Mythos 5.2, 5.1 and 5 from that family.

*Excluded models.* On both candidates, Claude Opus 4.5 and Claude Haiku 4.5 have the feature in beta through the Messages API and are not listed for Managed Agents. They interleave only with extended thinking, which is deprecated, plus the `interleaved-thinking-2025-05-14` beta header.

*Decision rule.* An agent on Claude Mythos Preview goes to the Claude API. Any other model above can use either candidate.